**Our web tier drops Claude Managed Agents webhook bodies onto a queue and throws the headers away after verification. Did we lose the `webhook-id` that the worker needs for spotting retries?**

You lost nothing. The top-level `id` in the JSON body holds the same value as the `webhook-id` header, so the worker already has it. If the header read `whe_9d5c1f7e...`, the body contains `"id": "whe_9d5c1f7e..."`.

That value belongs to the event, not to a single delivery. When Anthropic retries the event, the header and the body field both stay as they were, which makes either one suitable for deduplication. The web tier does still need the headers during verification: pass them untouched, along with the raw body, to the Python SDK's `client.beta.webhooks.unwrap()`.